**Comparison: the Claude.ai analysis tool and code execution**

Anthropic has described two ways for Claude to run code for analysis work. The analysis tool came first, in October 2024. Code execution is its successor: an Anthropic update of November 5, 2025 said the analysis tool was being replaced by code execution capabilities, which the company called more powerful.

**The analysis tool.** Anthropic characterized it as a code sandbox built into Claude.ai. There Claude could work through complex math, analyze data and iterate on different ideas before it gave its answer. Writing code was not new for Claude, as Anthropic pointed out, but running it inside Claude.ai was. Anthropic claimed that this made answers mathematically precise and reproducible as well as well-reasoned, and it credited the coding and data skills of Claude 3.5 Sonnet as the foundation.

**What the two share.** By Anthropic's November 2025 account, code execution can run all the same analysis that the analysis tool could.

**What code execution adds.** The update names three additions. Code execution can generate downloadable files such as spreadsheets, CSVs and reports. It can create visualizations. It can also handle complex workflows that involve multiple steps.

| | Analysis tool | Code execution |
|---|---|---|
| Date of Anthropic's description | October 24, 2024 | November 5, 2025 |
| Role | Being replaced, as of November 5, 2025 | The replacement |
| Scope Anthropic stated | Complex math, data analysis, iterating on ideas | The same analysis, plus downloadable files, visualizations and complex multi-step workflows |